A solutions consultant signed in to a protected MCP server through the MCP Inspector web client in the morning. Now he wants to work from a shell and wonders whether to copy tokens across.

No copying is needed. `mcpdo`, the experimental Inspector connection client, uses the same `oauth.json` and secret store as the other Inspector clients, so a server authorized in one of them connects with no prompt:

```bash
mcpdo connect my-server
mcpdo @my-server tools/list
```

In `mcpdo`, OAuth takes place at connect time. Step-up authorization in the middle of a session is not something `mcpdo` handles. To exercise that flow, he uses the one-shot CLI, `mcp-inspector --cli`.